Emem asks users to sign in at the moment they connect to it. The plugin, which the Claude marketplace lists as signed-in memory for AI agents, accepts four methods according to its listing: a passkey, Google, GitHub, or the single sign-on of the user's company. Single sign-on here means the login that the company itself provides.